The signature requirement for MCP tunnel certificates in Claude Enterprise is SHA-256 or stronger. It applies in two places: the certificate authority (CA) certificate that you bring, and the server certificate, when you issue that certificate yourself. A certificate of either kind with a weaker signature doesn't meet Anthropic's requirements for the tunnel.